**The MCP Client: Role and Structure**

The Model Context Protocol (MCP) divides an integration into two sides. A server offers functionality such as tools, and a client lets application code communicate with that server and use what it offers. The client is the bridge between the application's own logic and the server's functionality.

A typical real-world project sits on only one side of this bridge. A developer writes an MCP client or writes an MCP server, but normally not both. The Claude Academy course "Introduction to Model Context Protocol" departs from this pattern for teaching purposes: it builds a server and a client in one Python project so that learners can watch the two halves work together.

The course's client lives in `mcp_client.py` and has two components:

| Component | Origin | Purpose |
|---|---|---|
| MCP Client | Custom class written by the developer | Makes the session easier to use |
| Client Session | Part of the MCP Python SDK | The actual connection to the MCP server |

Resource management explains why the custom class exists. The Client Session is a live connection, and connections have to be cleaned up properly once the application has finished with them. Wrapping the session in a class of the developer's own puts that cleanup in one place, where it happens automatically. The rest of the application works with the wrapper, and the wrapper works with the SDK's session.